**`KeyError: 'status'` on an attestation activity**

*My Python job crashed on `activity["status"]`. I figured every Security posture attestation event has one?*

`status` is absent when the attestation was cleared. Its companion, `previous_status`, holds the value before the change and is absent when `action` is `attested`. On `org_security_control_attestation_updated` activities from the Compliance API's Activity Feed, both fields use the same three values:

- `completed`: Completed
- `accepted_risk`: Accepted risk
- `control_failed`: attested as Failed

Read them defensively:

```python
current = activity.get("status")            # absent when cleared
before = activity.get("previous_status")    # absent when action is "attested"
```

Using `.get` also handles a missing key and a `null` value alike, which is how these activities should be parsed.